**Q: I'm new to the `/chronology` skill in Anthropic's litigation-legal plugin. Which files can it read on its own, and what happens with my Outlook mailbox?**

In Step 2, called "Pull + read," the `/chronology` skill (in the GitHub repository anthropics/claude-for-legal) reads PDFs, `.eml` emails, `.docx` files and `.txt` files directly.

Email archives in Gmail or Outlook work differently. If an MCP connector for the archive is authenticated, the skill queries it by date range plus counterparty or key terms. If no authenticated connector exists, you export the relevant threads to a folder and the skill works from that folder. An Outlook mailbox can therefore feed the timeline either way, but the manual route puts the export step on you.